The Vaisala Xweather plugin, found in the Claude marketplace, has four tools for weather conditions and summaries, named in two pairs. The conditions pair is `xweather_get_weather_conditions` and `xweather_get_aggregated_weather_conditions`. The daily summary pair is `xweather_get_daily_weather_summaries` and `xweather_get_aggregated_daily_weather_summaries`. In each pair, the second name adds the word `aggregated` to the first.